`context_token_threshold`, a key of the `compaction_control` parameter in the Anthropic Python SDK (0.74.1 or later), determines when `tool_runner` replaces conversation history with a summary. Its default is 100k tokens, which the Claude Cookbook published November 24, 2025 calls a good balance for general long-running tasks. A configuration that omits the key therefore compacts at 100k:

```python
compaction_control={"enabled": True}
```

The default applies to SDK-based compaction, which suits older models or summarizing with a cheaper model. Server-side compaction is what the cookbook recommends for Opus 4.6.